**Design note: tool access and spending under the Claude Enterprise usage-based seat**

An organization moving off Standard and Premium seats has two separate questions to answer: who may use which tools, and how much may be spent. Claude Enterprise gives each question its own control.

**Tool access belongs to RBAC.** With the single Claude Enterprise seat, seat tiers are no longer used to control which tools a user can access. Admins manage that through role-based access controls (RBAC). A company that needs to keep certain users out of Claude Code or Cowork should configure its RBAC policies before migrating.

**Spending belongs to spend limits.** Claude Enterprise plans provide a hierarchy of three levels, each set by the Primary Owner or an Owner:

1. Organization, which covers the entire Claude Enterprise org.
2. Group controls, which cover groups with RBAC.
3. Individual, which covers a specific user.

The limits cascade, and a user can never exceed the org-level limit. Admins should implement limits at all three levels while choosing the organization figure carefully, because all accounts lose access to Claude Enterprise once it is hit.

**A leftover setting to look for.** An admin may earlier have set the org-level limit on usage credits to $0. That value persists through the migration, and a $0 org-level limit blocks all access, so users may be shut out immediately afterward. When people lose access unexpectedly after the move, the org-level spend limit settings are the first place to check.